To have a new Claude Managed Agents session pick up the most recent version of an agent, no version number is needed. An agent gains a new immutable version whenever an update changes it, and a session given just the ID gets the newest one available when it is created. With the Python SDK's beta namespace:

```python
session = client.beta.sessions.create(agent=agent.id, environment_id=environment_id)
```

Supplying `agent.id` as a bare string in this way is called the string shorthand form of the `agent` parameter.